Technicians at an appliance repair company write their manuals in Word, with wiring diagrams placed between the steps. A developer building a troubleshooting assistant converted the manuals to plain text, and the diagrams were left behind. For .docx files that contain images, the route on Claude Platform is to convert them to PDF first and use Claude's PDF support. It has built-in image parsing, and it allows citations from the PDF document.

After conversion, he uploads the PDF through the Claude Files API as `application/pdf` and references it in a Messages API `document` content block:

```json
{
  "type": "document",
  "source": {
    "type": "file",
    "file_id": "file_011CNha8iCJcU1wXNR6q4V8w"
  },
  "citations": { "enabled": true }
}
```

The optional `citations` field enables citations. The conversion step is needed because the `document` block doesn't support .docx directly.